"Do I have to be on a paid plan for this?" Tobias asked. He is a graduate student in history who uses Claude on the Free plan, and his lab partner on Pro had mentioned using her Claude account to get into a plugin without registering separately. Tobias also wondered what else the option was meant to do.

According to Anthropic's Claude changelog entry of December 16, 2026, signing in with Claude, which means using a Claude account to sign up for or sign in to supported plugins, is in beta on the Free, Pro, Max, Ultra, and Team plans. Tobias's Free plan is on that list, and so is his partner's Pro plan. As for its purpose, Anthropic states that the feature is for account creation and login only.